**Q:** We had started claiming the personal accounts on our company's domains, and now I see `domain_claim_cancelled` in the feed. What happens to those accounts at the deadline?

**A:** They will no longer be migrated or deactivated at that claim's deadline. A domain claim is a claim over personal accounts on verified domains. In the Claude Compliance API activity feed (`GET /v1/compliance/activities`), the `domain_claim_cancelled` activity (the `DomainClaimCancelled` object) records that a pending domain claim was cancelled before it took effect.

The `domain_claim_id` string identifies which claim was cancelled, for example "dclm_01Ab...". The activity also carries an `actor` field.